**Q: Surely the claude-api skill's `build-report.mjs` warns me if it can't use one of my eval result folders?**

It doesn't when the folder's name is the problem. The full viewer recognizes variant directories only when they are named `baseline` or `v<N>`, such as `v1` or `v2`. A directory with any other name, `new-model` for example, is skipped silently.

You catch it by reading the variant count in the header of `report.html`. If you ran the baseline plus one variant and the header says "1 variant", a directory was dropped because of its name. Rename it to fit the pattern, then rebuild by running the builder on `.claude/hillclimb/<flow>/` again and confirm that the header now shows the count you expect.